Zoom has to be able to reach a Team Chat or Chatbot integration's webhook endpoint, so the endpoint needs a public HTTPS address. This rule is listed under "Basic Requirements" in the "Deployment Guide (Team Chat / Chatbot)", a file of the team-chat skill in the partner-built Zoom plugin for Claude, published in Anthropic's knowledge-work-plugins repository on GitHub.